**What the stream shows after a thread is archived**

Archiving a subagent's thread in Claude Managed Agents (beta) uses this request:

```
POST /v1/sessions/{sid}/threads/{tid}/archive
```

An archived thread counts as terminated, and the session stream reports it with the thread's `session_thread_id` and `agent_name`. The same report is used when a thread fails with an unrecoverable error, and when a thread opened to consult an advisor model finishes its consultation, so an alert that treats every occurrence as a crash will misfire. The event is `session.thread_status_terminated`.